**My lookup tool threw an exception and took the whole client down**

*First week with Claude Managed Agents in Python. Should a failing custom tool end my loop? And what do I send if the tool returns an empty string?*

Keep going and report the failure to the session. A custom tool is one that your client executes, and its output goes back as a `user.custom_tool_result` event. Anthropic's Python reference loop catches the exception, sends `Tool failed: {error}` with `is_error` set to True, and substitutes `(no output)` for empty text:

```python
is_error = False
try:
    text = await call_tool(call.name, call.input)
except Exception as error:
    text, is_error = f"Tool failed: {error}", True
await sessions.events.send(session.id, events=[{
    "type": "user.custom_tool_result",
    "custom_tool_use_id": call.id,
    "content": [{"type": "text", "text": text or "(no output)"}],
    "is_error": is_error,
}])
```

`call_tool` is your own async function, and `sessions` is `AsyncAnthropic().beta.sessions`.